The idle timeout on a load balancer in front of the Claude apps gateway should be set longer than the gateway's keepalive interval, the spacing of the pings sent while a response stream is silent. Meeting that condition doesn't take a large value. A default such as the ALB's 60 seconds is enough to keep a quiet stream open. Gateways older than v2.1.229 are the exception on upstreams other than `provider: anthropic`: they send nothing in quiet periods and need an update or a raised timeout.